A prospect's role, tenure, company size and tech stack can strengthen a weak reason for reaching out until it is good enough to build a message on. Those details do not supply the reason themselves; they are enrichment, and a real hook is still needed. When Apollo or Clay is connected, either one can provide this contact and company information to outreach-composer, the skill for prospect emails in Anthropic's Small Business plugin.